**Q: OK, my Zoom code exchange worked and I have a token response in hand. What am I supposed to keep from it, and where does the user go next?**

Keep three things per user: the access token, the refresh token and the moment the access token expires. That is what the Express.js OAuth example in the authentication guide of the Zoom plugin for Claude does. Zoom's response gives the lifetime as `expires_in`, and the example converts it to an absolute timestamp with `Date.now() + (expires_in * 1000)`. It stores the values securely in a database under the user's ID, then redirects to `/dashboard`.

```javascript
const { access_token, refresh_token, expires_in } = tokenResponse.data;

// Store tokens securely (database)
await storeTokens(req.user.id, {
  accessToken: access_token,
  refreshToken: refresh_token,
  expiresAt: Date.now() + (expires_in * 1000)
});

res.redirect('/dashboard');
```